A complete register for a Xero month-end close cannot be assumed from a first page of results. Reads from the Xero connector arrive a page at a time, so halting after the first one and declaring the register finished is a mistake. The instruction to Claude is to ask for the month once for each bank account and once for each document type, such as bills and invoices, then continue until the response reports nothing further. That guidance is in the Xero reconciliation reference of month-end-prep, in Anthropic's Small Business plugin.